Debugging an issue through natural language, with answers grounded in data a team already relies on, is the use case behind one plugin in the Claude marketplace. By its listing's account, a user can run queries and inspect incidents and alert details because Claude has been enabled to work with logs, metrics and traces. The plugin making this claim is Coralogix, whose listing opens with "Bring Coralogix into your AI workflow."